**Q: I noticed something called Vapi MCP in the Claude marketplace. What does it do if I add it?**

Vapi MCP is a connector listed in the Claude marketplace for building, testing and managing Vapi voice AI agents from Claude. Vapi, as the listing describes it, is a platform for voice agents that make and answer phone calls. The connector lets Claude work inside your Vapi account, so you build and run voice agents by describing what you want. Its listed abilities cover creating and updating assistants, giving agents tools to use during calls, running simulations before launch, starting outbound calls, reviewing past calls, viewing phone numbers and searching Vapi's documentation.